Elena has just joined a parks agency, in a field office whose addresses end in `sub.example.gov`. Her colleagues at `example.gov` use Claude for Government without trouble, but her first sign-in is refused.

The cause is her email domain. Claude for Government sign-in refuses a new person whose email domain isn't one of the tenant's verified domains. A subdomain counts as a separate domain, so verifying `example.gov` doesn't cover `sub.example.gov`.

A tenant administrator resolves it on the Identity and access page. They enter the domain in the **Claim a domain** field, click **Claim**, publish the DNS TXT record they are shown, and click **Verify now** once the record is live. Elena also needs a routing rule, the instruction that places a matching person in an organization, because a new person whom no rule matches is refused too.